Three tickets reach a support technician on the same morning. One developer's Code tab in Claude Desktop won't start, and two others run but ignore company settings. All use Claude Desktop 2.9939.2 or later under a Claude apps gateway policy with `code` settings and a `desktop` key.

These symptoms appear when the session machine's managed settings don't name the gateway, or the machine doesn't reach it over HTTPS on a private network. The outcome depends on the connection and the Claude Code version that Claude Desktop bundles:

* HTTPS, bundled v2.1.296 or later: the Code tab doesn't start, and the reply to the user's prompt gives the reason.
* HTTPS, earlier bundled version: it starts without the `code` settings, and the session gives no notice.
* Plain HTTP, any bundled version: it starts without the `code` settings.

The technician checks both conditions on each machine.